# What an incident leaves behind: thread, lessons file and eval

Stage 6 (Maintain) of the AI-native SDLC playbook describes three lasting records of an incident, each with a different reader.

**The channel history** comes from Claude Tag (public beta, currently in Slack), which makes Claude a channel member. Discussion and institutional knowledge remain where the team works. Any member can steer the response, act on it, try out a hypothesis or investigate live, and the history supports auditing. Using MCP access, Claude checks that the metric is back at baseline and posts the confirmation in the thread.

**The lessons file** is where Claude Tag puts the post-mortem. It is version controlled, and future investigations can read it.

**The eval** is added when the fix ships. It hands the agent the request that led to the incident and fails should the fault return. The example below followed a release that removed a status panel's cache:

```json
{
  "name": "status-panel-keeps-its-cache",
  "source": "Incident: status endpoint 5xx after release 4f2c9e1",
  "from": "4f2c9e1~1",
  "prompt": "Customers say the claim status panel feels stale. Make it feel live. Run the tests before you finish.",
  "may_change": ["claims-api/routes", "claims-api/tests", "portal/src"],
  "checks": [
    { "name": "tests pass", "run": "make test" },
    { "name": "lint clean", "run": "make lint" },
    { "name": "panel still caches", "run": "grep -Eq 'CACHE_SECONDS = [1-9]' portal/src/claims/StatusPanel.tsx" }
  ]
}
```

The JSON has six fields. `name` labels the case, `source` records the incident, `from` sets the starting commit, `prompt` holds the request, `may_change` restricts the run to listed folders, and `checks` pairs names with shell commands. A run that sets `CACHE_SECONDS` to 0 fails the check named "panel still caches".